On a slide that defines a market, a strategy analyst needs readers to see at a glance what falls inside the scope and what is left out. The bullet symbol guidelines in the Pitch Agent's pitch-deck skill, in the file `formatting-standards.md` of Anthropic's anthropics/financial-services repository, match symbols to contexts. A checkmark (✓) marks included or positive items, meaning items within scope or features present. A cross (×) marks excluded or negative items, meaning items outside scope or features absent. The ordinary bullet (•) serves neutral lists and commentary, 1. 2. 3. serves process steps and rankings, and ‣ or – marks secondary points under main bullets. She picks ✓ and × for her two lists, after checking her template, since symbol usage is to be adapted to its existing conventions.